**An M3 work order shows `OrderReady`. I take it that means ready to start, so Claude for Manufacturing treats it as still open?**

No, the plugin treats it as closed. In the Claude for Manufacturing ERP connector file, Infor M3 work orders are judged by the name in their `WorkOrderStatus` field, and two names are given as closed: `OrderCompleted` and `OrderReady`. This differs from the handling of order lines and purchase orders, where the skills key status logic on numeric codes such as `66` for a delivered order line or `75` for a purchase order that has been put away. For a work order, the `WorkOrderStatus` name is what the skill reads.